To give admins time to review the change, Anthropic held back a new Claude Code default on Claude Enterprise, the Claude API, Claude Platform on AWS, Amazon Bedrock, Google Cloud's Agent Platform, and Microsoft Foundry when it announced it on August 7, 2026. Enterprise admins who wanted it sooner could make it the default through managed settings. Anthropic's plan at the time was to work with its cloud partners to switch these offerings over in the coming month and end charges for the extra tokens its classifier uses. The feature left opt-in there was auto mode, which screens tool calls with that classifier.